**Q: At what point in the conversation should the customer settle on a region for their Enterprise Frontier Safeguards bucket?**

After you've sent them two things, and which two depends on their cloud. If the customer will hold the Enterprise Frontier Safeguards (EFS) bucket in Amazon S3, send the list of supported AWS regions and the check for an AWS organization policy that blocks Anthropic. If they'll use Google Cloud Storage, send the supported Cloud Storage regions and the organization policies to check. Once they've picked, the region joins the new bucket name and their cloud account details in what they hand back to you for the Claude Platform setup.